A 409 error when updating a Claude Managed Agents agent can come from optimistic concurrency, where the request names a version that doesn't match. That check runs only when the request includes the `version` field. If you want the change applied with no such condition, omit the field, which has been optional since July 22, 2026. If you want mismatches rejected, send it.